Inkbox, a plugin in the Claude marketplace, gives an AI assistant a communication identity of its own, according to its marketplace listing. That identity consists of an email address, a phone number, SMS and iMessage. The listing says the assistant is "reachable by humans and other agents alike" through these channels, so both people and other AI agents can contact it.